**Which key and scope for Get Connector?**

Two kinds of credential work on `GET /v1/organizations/connectors/{connector_id}`, the Claude API endpoint that retrieves one of an organization's Connectors (remote MCP servers it has added):

- An Admin API key with either the `read:connectors` scope or the `read:org_audit` scope.
- A Compliance Access Key with the `read:compliance_org_data` scope.

The second option has a condition attached: `read:compliance_org_data` is accepted only while the Compliance API is enabled. Whichever key you use, the Connectors API is in beta, is limited to Claude Enterprise organizations without HIPAA readiness enabled, and requires the `anthropic-beta: ce-connectors-2026-09-16` header on every request.